Very long tasks in Claude Code need Claude to work uninterrupted. One way to support that is to tell Claude to have a background agent verify the work on completion. Where the workflow has to be auditable, the preferred choice is deterministic checks in an agent `Stop` hook. A third-party option exists too, with a warning: Anthropic neither reviews nor sanctions community plugins, and in a managed environment you should ask your administrator before installing any. That community plugin is named "ralph-wiggum".